Which parts of a schema are expensive for Claude Haiku 5.5 to enforce? A parameter left out of `required` roughly doubles a portion of the state space, and a request can have at most 24 of these. A parameter that accepts several types through `anyOf` or a type array is especially expensive because its cost is exponential, and a request can have at most 16. Optional parameters and union types are thus two drivers of grammar compilation cost in structured outputs on Claude 5.5 and earlier models, including Claude Mythos Preview.